Sessions sorted by kind of output, with groups such as code, content drafts, documentation and analysis, appear in a Claude Enterprise smart report under the heading Deliverables produced. A reader who instead wants to see what each session produced should look at a different part of the smart report, the one titled Task outcomes. Every report includes both.